Charging a user or starting a subscription from an MCP server calls for PCI compliance and secure payment processing. Data collected in band, through the MCP client, cannot meet those requirements, so the transaction has to happen somewhere else. The Model Context Protocol feature designed with this case in mind is URL mode elicitation, in which the server sends the user to an external URL for an out-of-band interaction. Payment and subscription flows are one of the three use cases that motivated it in proposal SEP-1036, created on 2025-07-22.